**Honest question: Claude already knows a ton. Why bother building a knowledge graph and feeding it in when I could just ask?**

Two reasons: traceability and private data. The Claude Cookbook knowledge graph guide asks `claude-sonnet-5-5` the same question with and without graph context. The answer without the graph draws on pretraining, and it may well be correct for a famous subject like Apollo 11. The graph-grounded answer is traceable, because each claim cites an edge (a typed relation between two entities) that was extracted from a specific document. The difference becomes decisive on a private corpus that Claude has no prior knowledge of. There, only the graph-grounded answer works at all.